`POST /v1/organizations/claude_tag/bundles/{bundle_id}/targets` attaches a Claude Tag bundle to a Slack channel. The body sets `type` to `slack_channel`. Its `slack_channel_id` takes the `id` found in `data` of a `GET /v1/organizations/claude_tag/slack_channels` lookup, not the channel ID that Slack shows. The Claude Tag API is in beta and available to organizations on a Claude Enterprise plan.

```bash
curl -X POST \
  "https://api.anthropic.com/v1/organizations/claude_tag/bundles/$BUNDLE_ID/targets" \
  -H "content-type: application/json" \
  -H "x-api-key: $ANTHROPIC_API_KEY" \
  -H "anthropic-version: 2026-10-21" \
  -H "anthropic-beta: experimental-claude-tag-2026-10-21" \
  -d '{
    "type": "slack_channel",
    "slack_channel_id": "slch_011CZkZmRt4vNq8sHbYw2KdX"
  }'
```